Working in a Python notebook, a geology graduate student starts an agent on a rock-sample summary and leaves for lunch. On returning she wants a single cell she can rerun to see whether the summary passed its checklist.

She defined the task as an outcome in Claude Managed Agents (beta), so a grader evaluates the work against her rubric. The Python SDK can fetch the session again and print each outcome's result:

```python
session = client.beta.sessions.retrieve(session.id)

for outcome in session.outcome_evaluations:
    print(f"{outcome.outcome_id}: {outcome.result}")
```

The `retrieve` call polls the session, and the loop prints one line per entry, pairing the outcome's ID with its result. A passing summary produces something like `outc_01a...: satisfied`. If the line ends in `pending`, `running` or `evaluating`, the evaluation has not completed, and she reruns the cell later.